Tomás built a video-transcoding helper on the Messages API, where his code tells the model that a long job is still going and delivers the outcome afterwards. He is now moving it to Claude Managed Agents and plans to port that "still working" logic unchanged.

He shouldn't, because two different features share the name async tools. In the Messages API, your code tells the model that a call is still running and sends its result later. In Managed Agents, the server does that, and each call gets at most one result.

For the port, Tomás creates the session with `async_tools={"type": "enabled"}`, on a model that supports it, and drops his placeholder replies. His client runs the transcoding job and sends a single result for that call when the job finishes. A placeholder followed by a real answer would be two results for one call.